**We run a mix of Macs, Windows PCs, and a few Linux workstations. Where exactly does the organization plugins folder go on each?**

Claude Desktop on 3P reads organization plugins from a system-wide `org-plugins/` directory whose path depends on the platform:

| Platform | Path |
| - | - |
| macOS | `/Library/Application Support/Claude/org-plugins/` |
| Windows | `C:\Program Files\Claude\org-plugins\` |
| Linux | `/etc/claude-desktop/org-plugins/` |

The Linux path requires Claude Desktop 18.35363.0 or later, so check the version on those workstations. On every platform, only administrators should be able to create or modify the directory.